**Migration note: adopting strict tools changes the `max_tokens` retry in the Claude API**

An application that moves its Claude Messages API tool definitions to strict tools has to revisit one piece of logic: the retry that recovers a truncated tool call.

A response with `stop_reason: "max_tokens"` ended because it reached the `max_tokens` value of the request, so its content is cut short. Ordinary text can be continued with a further request. A tool call that was cut off midway needs different treatment: send the request again with a higher limit to obtain the whole call.

*Before, without strict tools.* The Python code below retries when the final content block is a `tool_use` block, which is the block that carries a tool call:

```python
if response.stop_reason == "max_tokens":
    last_block = response.content[-1]
    if last_block.type == "tool_use":
        response = client.messages.create(
            model="claude-opus-5-6",
            max_tokens=4096,
            messages=messages,
            tools=tools,
        )
```

*After, with strict tools.* The response can leave the cut-off call out altogether. The last block then reveals nothing about it, and the inner `if` would skip a retry that is needed. Remove that condition so that every `max_tokens` stop triggers the retry:

```python
if response.stop_reason == "max_tokens":
    response = client.messages.create(
        model="claude-opus-5-6",
        max_tokens=4096,
        messages=messages,
        tools=tools,
    )
```

Both versions resend the original `messages` and `tools`, and only the limit changes. The figure 4096 is an example of an increased limit, so pick a number above the one that the first request used.

Neither version is meant for requests that enable Resumable Messages, a beta feature under which one turn can span several requests. Those requests have their own steps for a `max_tokens` stop.